**Worked Example: The Northwind Renewal in Claude Cowork**

This example follows Claude Academy's "Prep the vendor negotiation" use case, an Operations task in Claude Cowork that takes around 10 minutes and turns a contract and its renewal proposal into talking points, leverage and a redline summary.

**Inputs.** An operations manager builds one working folder, `Procurement / Northwind-renewal-2026`, holding the current agreement, the renewal proposal, and a spreadsheet with the usage export and comparable quotes:

```
Northwind-MSA-2024-signed.pdf
Northwind-renewal-proposal-2026.pdf
usage-and-comparables.xlsx
```

**The request.** The manager makes four deliberate choices. She names the redline columns as clause, current, proposed and our position, so no change slips past and Legal can scan the table in two minutes. She asks for three asks ranked by value, which tells her what to trade and what to hold on the call. She asks for a walk-away line, since the brief is incomplete without the point at which she would leave the table. And she grounds the argument in her company's own spend data, so it rests on her numbers and not on Northwind's slide.

**Outputs.** Cowork diffs the 2024 agreement against the 2026 proposal within the folder. The redline table and the negotiation brief are written back there, beside the three input files.

**Afterward.** The manager creates a Cowork project from the procurement folder. Her fallback positions and standard contract terms now stay attached for Northwind and for every later renewal.